Before adding request monitoring, the lead on a crossword-hint service checks two things: whether the capability is still experimental, and whether it covers both the older model in production and the newer one under test.

OpenTelemetry tracing on Claude Platform has stable status, and it supports these models:

- Fable: `claude-fable-5-2`, `claude-fable-5-1`, `claude-fable-5`
- Mythos: `claude-mythos-5-2`, `claude-mythos-5-1`, `claude-mythos-5`, `claude-mythos-preview`
- Opus: `claude-opus-5-6`, `claude-opus-5-5`, `claude-opus-5`, `claude-opus-4-8`, `claude-opus-4-7`, `claude-opus-4-6`, `claude-opus-4-5-20251101`
- Sonnet: `claude-sonnet-5-6`, `claude-sonnet-5-5`, `claude-sonnet-5`, `claude-sonnet-4-6`
- Haiku: `claude-haiku-5-5`, `claude-haiku-4-5-20251001`

The service runs `claude-sonnet-4-6` in production and is trying `claude-sonnet-5-6`. Both are on the list, so tracing from the Anthropic SDK or the Claude API applies to either model.